Rashid, an IT lead at a regional retailer, expects a flood of help requests if every store manager must log in separately to a new tool that is being linked to Claude. He wants to know whether that step can be skipped.

On Team and Enterprise plans, the link is a custom connector to a remote MCP (Model Context Protocol) server, which an Owner or Primary Owner adds under Organization settings > Connectors. During that process, some organizations also see "Auto-connect," an option that lets members connect without signing in themselves. Not every organization sees it, so Rashid should have the Owner check whether it appears for theirs. Auto-connect is set up after the connector has been added, so adding the connector comes first.